Personal keys and service account keys are two types of Claude Developer API key, and they serve different users. A personal key is the right choice for a tool that asks for a key and that nobody but you runs. A service account key is meant for a shared or unattended workload that must use a key. Its advantage there is that it keeps working when one person leaves.